Marisol's travel-audit assistant hands the model dozens of records and asks it to add them up. She doesn't trust totals tallied that way, so she re-sums everything in a spreadsheet afterward.

Programmatic Tool Calling (PTC) in the Claude API lets Claude write code that calls her tools and handles the results in the code execution environment, so arithmetic and aggregation are done in Python. In the Claude Cookbook example of November 24, 2025, `claude-sonnet-4-6` delegated the summing to Python code rather than mentally tracking dozens of expenses with complex metadata. That reduced the load on the model and ensured precise calculations. It also kept irrelevant metadata, such as receipt URLs and merchant locations, out of the model's context entirely. With PTC, the totals in Marisol's assistant would come from executed code.